**Surely findings marked "refuted" are stripped before the orchestrator sees them? That seems like the point of verifying.**

They stay in. In Anthropic's Python orchestration mode example for the Claude API, `run_workflow` (the function behind the Workflow tool) applies no filter based on the verdict. It builds one string in which every subagent result is followed directly by its verifier's verdict, numbered from 1:

```text
[agent 1: <task>]
<result>

[verify 1]
<verdict>
```

These blocks are joined with blank lines and returned as the Workflow tool's output. A refuted result appears beside the reason it was refuted, and a confirmed one appears beside its supporting evidence. The weighing is left to the orchestrating model, `claude-opus-5-6` in the example, which receives each finding together with its verdict.